**Decision guide: does a 3D task match the Meshy plugin?**

The questions below compare a task with the capabilities claimed in the listing for Meshy, a Claude marketplace plugin that does its work with the Meshy AI API.

*Does the task end in a physical object?* Preparing models for 3D printing is one of the listed capabilities, so someone who wants to get a figurine model ready for a printer has a matching use.

*Does a character need to move?* The listing covers both rigging and animating characters. To rig a character is to fit it with a skeleton of controls that lets it be posed; to animate it is to put it in motion.

*Is a new asset needed?* Meshy generates 3D models, and it generates textures (the surface detail that covers a model) and images as well. A request for a model of a chair, a texture for a wall or a flat picture falls under generation.

*Does the marketplace label matter to the choice?* Meshy is marked "Anthropic verified" on its marketplace page.

A yes to any of the first three questions means that the task is among those the plugin's description names. The listing itself is found at claude.com/marketplace/plugins/meshy.